**SQL that carries over between BigQuery, Snowflake, PostgreSQL and Databricks**

Four operations are written the same way in BigQuery, Snowflake, PostgreSQL and Databricks: counting distinct values with `COUNT(DISTINCT x)`, `CASE WHEN`, `COALESCE()`, and joining strings with `CONCAT()` or `||`. Today's date and the present timestamp are the exceptions. PostgreSQL drops the parentheses in `CURRENT_DATE` and uses `NOW()`, whereas the other three call `CURRENT_DATE()` and `CURRENT_TIMESTAMP()`. The comparison appears in `references/sql-dialects.md`, under the data-context-extractor skill of the data plugin in Anthropic's knowledge-work-plugins GitHub repository.